**`/fast` and `--settings` on Claude Models on Google Cloud (Anthropic managed)**

`/fast` turns on Claude Code fast mode, the lower-latency and higher-cost configuration, and on Claude Models on Google Cloud (Anthropic managed) it must be run in each interactive session. From a model without fast mode on this provider, the command switches the session to Opus 5.5. Non-interactive mode uses flags instead: `--model` with Opus 5.5 or later, or Fable 5.2, and `--settings` with the fast mode value.

```bash
claude -p "Summarize this project" --model claude-opus-5-5 --settings '{"fastMode": true}'
```

Claude Code v2.1.352 or later is required, or v2.1.354 for Opus 5.6.